Prompt caching on the Claude Platform, which caches frequently used context between API calls, is recommended by Anthropic for large document processing: complete long-form material, images included, can go into the prompt without increasing response latency. Anthropic also suggests it for talking to books, papers, documentation, podcast transcripts and other long-form content, where the entire document or documents are embedded in the prompt and users ask questions about them.